**Our log rotation wipes everything after seven days. Is a week long enough for a service that calls Claude Platform on AWS?**

A week falls short of Anthropic's recommendation, which is to log your Claude Platform on AWS activity on at least a 30-day rolling basis. Two purposes lie behind that window: understanding your usage patterns and investigating issues. Thirty days is the recommended minimum, so a longer window also fits the advice.

If AWS CloudTrail is part of how you log, remember that inference requests are Data events. CloudTrail records them only with explicit data event logging configuration, which incurs additional CloudTrail charges.